An internal-tools developer at a logistics company added a new permission to the app her colleagues use inside Zoom. Sign-in still appears to finish, yet the new feature's calls fail.

The In-Client OAuth step of the Zoom Apps SDK preflight runbook, from the partner-built Zoom plugin in the anthropics/knowledge-work-plugins repository, covers the authorization setup of a Zoom App. It asks for three confirmations. The app must use the correct redirect and callback handling for the Zoom Apps flow. If the app implements state or PKCE handling in its OAuth exchange, that handling must be validated. Finally, the scopes, which are the permissions the app is granted, must be confirmed, and the app must be re-authorized after scope changes.

The last point fits her case: having changed the scopes, she needs to re-authorize and then retry the calls, while also verifying the callback and any state/PKCE handling.